To get a user into a Zoom meeting as a participant from a React Native app, the app first authorizes the SDK with a Meeting SDK JWT and then supplies a meeting number and a password. In the Zoom Meeting SDK React Native wrapper, those steps are `initSDK(jwtToken)` and then `joinMeeting(meetingNumber, password)`. The Zoom plugin, a Claude plugin in the `anthropics/knowledge-work-plugins` GitHub repository, labels this sequence "Participant join".